**Q: Say an MCP server already exists for our system. What does Claude for Manufacturing hand us, and what's left for our people?**

That depends on who published the MCP (Model Context Protocol) server. The plugin's custom-connector skill treats the two cases as separate tiers of its access ladder.

At Tier 1, a vendor MCP, the skill produces a research finding, a plan-tier check, step-by-step setup instructions, a scope recommendation and a test call once connected. Your admin generates the credentials and enables the connector.

At Tier 2, a community MCP, the skill produces an evaluation covering currency, maintainer, requested scope and a security review, along with a recommendation and setup instructions. You or an engineer installs it.